**Letting Zoom attendees register once with automatic approval**

When attendees should sign up a single time and be approved automatically, two fields in a Zoom meeting's `settings` do the work: `registration_type: 1` for registering once and `approval_type: 0` for automatic approval. The meeting remains a scheduled one (`type: 2`). These values come from the Zoom plugin's meeting lifecycle example in Anthropic's knowledge-work-plugins repository, where a "Product Demo" sample adds `meeting_authentication: false` as a third setting. The settings block below belongs to the object the example calls `meetingWithRegistration`.

```javascript
settings: {
  approval_type: 0,
  registration_type: 1,
  meeting_authentication: false
}
```